**Did a teammate edit my agent? I fetched it from Claude Managed Agents and it holds values that aren't in the definition I wrote.**

Extra values alone don't show that anyone edited it. A read of an agent in Claude Managed Agents can hold fields and default values that you never sent. The stored object and your definition can therefore differ even when every setting you chose is still in place.

This matters when code decides whether to send an update. A whole-object equality test can report a change that isn't one. Go through the fields that you set, look up each one in the read, and compare only those. If they all match, the agent needs no update. If one differs, that is the real difference to act on.